**Decision guide: which part of the Anthropic–BCI webinar matches your question**

"Transforming Financial Analysis at scale: How BCI leverages Claude's Financial Analysis solution" is an on-demand webinar presented by Anthropic and British Columbia Investment Management Corporation (BCI). Its subject is the way AI tools like Claude's Financial Analysis Solution are changing investment research and financial modeling, a change Anthropic calls revolutionizing. The questions below map to the topics Anthropic listed for the session.

**How does an institutional investor use the product?** The relevant part is the set of BCI examples. BCI uses Claude's Financial Analysis Solution, and the webinar covered its implementation and use of AI in its investment processes. Ben Letalik, BCI's Senior Director, Digital Transformation & Innovation, was a featured speaker.

**What role do integrations play in research?** The webinar included a deep dive into financial MCP integrations. According to Anthropic, MCP integrations create seamless research workflows.

**What does a large rollout involve?** Implementation best practices were a topic of their own, covering strategies for deploying advanced financial analysis solutions at scale. Anthropic presents these strategies as proven.

**What outputs were demonstrated?** The remote terminal portion featured live demonstrations that generated comprehensive Excel models, presentations and expanded analytical outputs.

Anthropic's own featured speakers for the session were Nicholas Lin, Head of Product for Financial Services, and Ally Mueller of GTM.